Evaluation of an outcome that you defined for a Claude Managed Agents (beta) session waits for workflow runs, the executions of multi-agent programs that the agent writes. An open run blocks the start of any evaluation, and the run's state makes no difference: a running run and an idle run both count as open. The turn in which the agent reads the run's result is able to start an evaluation.